Anthropic's finance and strategy team saw its development velocity move from weeks to hours with Claude Cowork, according to Anthropic. The company also reported that non-technical team members built interactive dashboards without filing a ticket, and that alerts began showing the likely driver next to a metric that had moved. One account executive built a book-of-business dashboard covering credit usage, per-account ARR (annual recurring revenue), momentum indicators and drill-downs. His manager also used it to look across every rep on her team.